**ENOSPC versus EDQUOT in Claude Code**

The wording of a Claude Code disk message tells you which files to delete on the volume that holds its temporary directory.

- `Disk full: this computer's volume` or `disk is full (ENOSPC)`: remove files you don't need from anywhere on that volume.
- `Disk quota used up:`, `disk quota is used up (EDQUOT)`, or `Disk full: a test write`: remove your own files on that volume, even when it still shows free space.

After either cleanup, have Claude run the command again.